**Passing a version, beta names or a workspace when archiving a Claude API environment**

A request that archives an environment can state an API version, name beta values and identify a workspace, and it does each through a header. The version string goes in `anthropic-version`. Beta values go in `anthropic-beta`, which is typed as an array of `AnthropicBeta`. The workspace ID string goes in `anthropic-workspace-id`. These are the three optional headers of the Claude API's beta Archive Environment endpoint, `POST /v1/environments/{environment_id}/archive`.